# Spans that come from Anthropic SDK tracing

SDK tracing is the part of OpenTelemetry tracing for the Claude API that runs inside your application. In a Messages tool runner trace, the Anthropic SDK emits three kinds of spans: `anthropic.messages.tool_runner` for the helper that runs your tools and sends results to Claude, `anthropic.custom_tool_use` for a custom tool's run, and a client span for each request. You get these spans by setting up SDK tracing.